The official Greenhouse MCP server, which connects Claude to a Greenhouse recruiting workspace, includes bulk creation tools. Its Claude marketplace listing shows these names, each starting with `bulk_create_`:

```
bulk_create_candidates
bulk_create_jobs
bulk_create_openings
bulk_create_users
bulk_create_custom_field_options
bulk_create_blocked_spam_sources
```

The record types named are candidates, jobs, openings, users, custom field options and blocked spam sources.